**Turning on data sharing to clear a 403**

Repeated 403 responses to Claude Opus 5.6 requests on Claude Models on Google Cloud (Google managed) can mean the model's 30-day data retention requirement isn't met. They keep coming until data sharing is turned on. The same shortfall looks different on the Claude API, where the request fails with a 400 error instead. The requirement behind both codes is new relative to Claude Opus 5.5 and is waived only for organizations eligible for zero data retention (ZDR) with Claude Opus 5.6.